**`disableNonessentialServices` and spellcheck**

`disableNonessentialServices` is a managed-configuration key of Claude Desktop on third-party (3P), and it affects spellcheck as well as icons and widgets. With the key set to `true`, the app on Linux doesn't download spellcheck dictionaries. In Claude Desktop 20.24353.0 or later, the app on Windows skips the download too, for the languages that Windows can't check itself. The visible effect is that misspelled words in a language aren't underlined when the app lacks that language's dictionary.